**Pre-merge checklist: Agent Skills on the Claude Messages API with the Go SDK**

Run through these items before shipping Go code that uses Agent Skills, such as the `pptx` skill for creating presentations. Nothing here needs the beta namespace; the calls go to `client.Messages.New`.

1. **The skill is declared as `anthropic.SkillParams`.** An Anthropic-provided skill sets `Type: anthropic.SkillParamsTypeAnthropic`, a `SkillID` such as `"pptx"`, and a `Version` such as `anthropic.String("latest")`.
2. **Skills travel in `OfContainers`.** That variant of the `Container` union takes `&anthropic.ContainerParams{Skills: skills}` and loads them.
3. **A code execution tool is in `Tools`.** Skills need one. `CodeExecutionTool20260521Param` fills the role.
4. **Follow-ups repeat the setup.** A later request on the same container sends the same `Skills` and the same code execution tool again, and adds the container's `ID` next to the skills.
5. **History is complete.** The follow-up's messages are the original user message, `response.ToParam()`, and the new user message.

Building the parameters in one function satisfies items 1 to 4:

```go
func deckParams(msgs []anthropic.MessageParam, containerID string) anthropic.MessageNewParams {
    p := anthropic.MessageNewParams{
        Model:     "claude-opus-5-6",
        MaxTokens: 16000,
        Container: anthropic.MessageCreateParamsContainerUnion{
            OfContainers: &anthropic.ContainerParams{Skills: []anthropic.SkillParams{
                {Type: anthropic.SkillParamsTypeAnthropic, SkillID: "pptx", Version: anthropic.String("latest")},
            }},
        },
        Tools: []anthropic.ToolUnionParam{
            {OfCodeExecutionTool20260521: &anthropic.CodeExecutionTool20260521Param{}},
        },
        Messages: msgs,
    }
    if containerID != "" {
        p.Container.OfContainers.ID = anthropic.String(containerID)
    }
    return p
}
```

The first call passes `""`. A revision such as "Add a fourth slide" passes `response.Container.ID`. Generated files come back as `FileID` values in the result blocks, ready for `client.Files.Download`.